Some recipes on a meal-planning site end mid-sentence, although the Ruby job that produced them in bulk through Claude logged every item as a success. The developer had been publishing anything marked successful without looking further.

For Message Batches in the Claude API Ruby SDK, a result of type `:succeeded` includes refused and cut-off replies. The type alone therefore does not show that the text is complete. The field to check is `result.message.stop_reason`, which says why the reply stopped:

```ruby
client.messages.batches.results_streaming(batch.id).each do |entry|
  result = entry.result
  next unless result.type == :succeeded
  puts "[#{entry.custom_id}] #{result.message.stop_reason}"
end
```

With the stop reason recorded beside each recipe's `custom_id` (the label set on its request), the site can hold back refused or truncated recipes and publish the rest.